Porting a raw HTTP script, written with curl or httpx, from a Claude API key to an OAuth token issued through the `ant` command-line tool means editing the header name as well as the secret. The line that began with `x-api-key:` has to go. A request to `https://api.anthropic.com/v1/messages` then carries these three headers, none of them an OAuth beta header:

```sh
-H "Authorization: Bearer $(ant auth print-credentials --access-token)" \
-H "anthropic-version: 2026-10-21" \
-H "content-type: application/json"
```

The first of them, `Authorization: Bearer`, is where OAuth tokens belong.